**Q: If I run a Claude Code skill with text after its name, does all of that text end up in $ARGUMENTS as one string?**

Yes. In a skill's SKILL.md file, `$ARGUMENTS` is a placeholder that holds all the arguments as a single string. The skills reference in the claude-code-setup plugin illustrates this with a deploy skill: invoking `/deploy staging` makes `$ARGUMENTS` equal "staging".

You write the placeholder wherever the skill's instructions need the user's input. The `new-component` example skill from the same reference, which scaffolds a React component, uses it this way:

```
Create component: $ARGUMENTS
```

The `gen-test` example does the same with the line `Generate tests for: $ARGUMENTS`, which names the target for test generation.